A ski resort's app developer already calls Claude and now wants guests' questions matched by meaning to pages about trails and lessons. She looks for a credential for this and doesn't know where it is issued.

Matching by meaning needs embeddings, which are numerical vectors of text. Anthropic doesn't offer its own embedding model. One provider is Voyage AI by MongoDB, and access to its models, such as `voyage-4`, begins with a model API key from MongoDB Atlas:

1. Log in to MongoDB Atlas, or sign up for an account.
2. Inside an Atlas project, choose **AI Model APIs** in the navigation bar.
3. Click **Create model API key**.
4. Enter a name for the key and click **Create**.

For convenience, she can then store the key in an environment variable:

```bash
export VOYAGE_API_KEY="<your model API key>"
```